A bicycle-parts distributor turns supplier emails into catalog records and relies on Claude Opus 5 to return data in a fixed shape. Its organization uses customer-managed encryption keys (CMEK), and the developer is preparing the move to Claude Fable 5.2.

The fixed shape comes from structured outputs, which cover two settings: strict tool use (`strict: true` on a tool) and JSON outputs (`output_config.format`). In a CMEK organization, Claude Opus 5 supports structured outputs and Claude Fable 5.2 doesn't.

Every request that moves to `claude-fable-5-2` therefore has to lose both `strict: true` and `output_config.format`. The checking shifts to the distributor's own code, which validates the model's output and any tool input before a record is written to the catalog. This restriction is tied to organizations with customer-managed encryption keys.